# How to recover a draft, find a session and stop background agents from the keyboard in Claude Code

These steps use shortcuts from Claude Code 2.1.288 (October 2, 2026) and 2.1.290 (October 5, 2026).

## Bring back a prompt cleared with Ctrl+C

1. Leave the prompt empty.
2. Press Up.

The draft returns, including any pasted text and images. Version 2.1.288 added this recovery.

## Find a session in the agents view

The agents view lists your sessions in groups.

1. Press Ctrl+F and type the session's name. The `n:<text>` filter, which matches session names and tasks, is another way to narrow the list.
2. Press Enter.

In 2.1.288, Enter was changed for both the `n:` filter and Ctrl+F search. It opens the session whose name matches best, where it previously opened the top row.

To move through the list by section, press Alt+↑ or Alt+↓, which jump between groups. Both Ctrl+F and the group jump were added in 2.1.288. If either one clashes with your habits, rebind it in keybindings.json, where rename can be rebound too.

## Stop all background agents

Press Ctrl+X Ctrl+K. The shortcut stops every background agent, including ones other than the agent you are looking at. Version 2.1.290 made permission prompts from background agents show this shortcut, so it is on screen when a background agent asks for approval.

| Goal | Keys |
|---|---|
| Restore a cleared draft | Up on the empty prompt |
| Search sessions by name | Ctrl+F |
| Jump between groups | Alt+↑/↓ |
| Stop all background agents | Ctrl+X Ctrl+K |